**How to size an embedded Zoom meeting in Component View**

Component View is the mode of the Zoom Meeting SDK for Web that renders an embeddable meeting UI inside a custom container element. Client View, the other mode, shows a full-page UI in an automatic `#zmmtg-root` container. The Component View skill in the partner-built Zoom plugin for Claude (anthropics/knowledge-work-plugins) gives three techniques for controlling the size of the embedded meeting.

**1. Set the initial size.** Pass the starting dimensions to `client.init()` under `customize.video.viewSizes.default`, next to `zoomAppRoot`, the option that names the container element. Here `client` is the instance returned by `ZoomMtgEmbedded.createClient()`.

```javascript
await client.init({
  zoomAppRoot: element,
  customize: {
    video: {
      viewSizes: {
        default: { width: 1000, height: 600 }
      }
    }
  }
});
```

**2. Change the size from code.** According to the skill, the size of the container element determines the size of the meeting UI. Dynamic resizing therefore comes down to changing the container's `style.width` and `style.height`:

```javascript
document.getElementById('meetingSDKElement').style.width = '1200px';
document.getElementById('meetingSDKElement').style.height = '800px';
```

**3. Make the video resizable.** Set `isResizable` to `true` in the `video` part of `customize`:

```javascript
customize: {
  video: {
    isResizable: true
  }
}
```

The first and third techniques are both settings under `customize.video`: `viewSizes.default` holds the starting width and height, and `isResizable` makes the video resizable. The second technique is ordinary DOM styling applied to the element that holds the meeting, which in this example has the id `meetingSDKElement`.